Someone new keeps appearing in copy on Oliver's emails with a hotel that buys his coffee. Her address ends in the same domain as the purchasing manager he already deals with, but she isn't listed on the deal.

The associated-contacts check in `crm-autopilot`, a skill in Anthropic's small-business plugin, looks for people on recent emails or meetings with a deal's contacts who aren't themselves associated to the deal. The evidence it requires is specific: an email CC or meeting attendee whose domain matches an existing deal contact's domain but who isn't on the deal. The woman copied on Oliver's emails meets that test.

The skill tells Claude to propose adding the missing contact or contacts to the deal. If the person doesn't exist in the CRM yet, the contact is created there first. Nothing is written until Oliver approves.